**Troubleshooting long Claude API conversations that use thinking**

*Symptom: the context window fills sooner than the visible text suggests.*
Thinking counts against the context window, so an estimate built only from user messages and final answers leaves something out. A second factor is retention. Claude models differ in which thinking blocks from earlier turns they keep, which makes the retention behavior of your specific model the next thing to establish.

*Symptom: prompt cache hits stopped after an edit to the application.*
Thinking interacts with the prompt cache, and some changes invalidate it. List what differs between the last request that hit the cache and the first one that missed, then compare that list with the invalidation rules for thinking. An application that uses extended thinking should consult the caching behavior defined for extended thinking, because that feature has its own rules for caching as well as for budgets, model support, interleaving and turn structure.

*Symptom: thinking content is displayed differently from what you expected.*
Thinking configuration on Claude Platform includes display defaults. If the application never made a display choice, find out which default is in effect before suspecting the rendering code.

*Symptom: a request behaves differently once thinking is enabled.*
Specific limits apply to requests that use thinking. Compare the rest of the request with those limits, since a request written without thinking in mind was never checked against them.